Keyword matching was Amara's first attempt at sorting video topics by genre, and her list of rules grew with every odd topic that users typed into her script tool. She wanted Claude to make the choice through the Claude API.

That is the categorization step of a routing workflow, a pattern where a request is classified and then handled by a specialized prompt. The categorization prompt can wrap the input and the options in XML tags, and the server sends it to Claude as a user message:

```
Categorize the topic of a video into one of the listed categories:
<topic>Python functions</topic>

<categories>
- Educational
- Entertainment
- Comedy
- Personal vlog
- Reviews
- Storytelling
</categories>
```

Amara places each user's topic inside the `<topic>` tags. The category that Claude replies with tells her server which prompt template to use for the script.